**Why can't I put my `ToolParam` straight into `Tools`?**

*I defined a custom tool as `anthropic.ToolParam` in the Anthropic Go SDK, but the `Tools:` field wants some other type. I'd also like to add web search next to it.*

Every entry in the `Tools:` slice is an `anthropic.ToolUnionParam`, a union struct with one `Of*` field per kind of tool. Wrap a custom tool by passing its pointer as `OfTool`. Wrap an Anthropic-defined tool, such as web search, with the `Of*` field that matches it.

```go
addTool := anthropic.ToolParam{
    Name:        "add",
    Description: anthropic.String("Add two integers"),
    InputSchema: anthropic.ToolInputSchemaParam{
        Properties: map[string]any{
            "a": map[string]any{"type": "integer"},
            "b": map[string]any{"type": "integer"},
        },
    },
}
tools := []anthropic.ToolUnionParam{
    {OfTool: &addTool},
    {OfWebSearchTool20260318: &anthropic.WebSearchTool20260318Param{}},
}
```